A `tool_result` block reports failures as well as successes for the Claude API's bash and text editor tools. When an operation goes wrong, the application puts the error text in `content` and sets `is_error` to `true`, which lets Claude recover:

```json
{"type": "tool_result", "tool_use_id": "...", "content": "<error text>", "is_error": true}
```

The shape is identical for `bash_20250124` and for `text_editor_20250728`.